**Will promotional credits cover linked usage?**

*A customer has promo credits in their Claude Console account. If they link to our app, those get used first, I assume?*

Don't promise them that. Under Anthropic's linked billing, which is in beta and lets a customer link its Claude Console organization to your platform and be billed directly, linked usage is charged to the customer's prepaid balance or invoice. Some promotional credits can't be used to pay for it. Anthropic may also update the list of what can and can't pay as its credit programs change, so eligibility today isn't fixed.